Did the committee agree in the spring to replace the roof, or only to gather quotes? Tomás, the volunteer treasurer of a housing cooperative, cannot remember, and he is equally unsure who promised to phone the contractors. Both answers were spoken aloud in an earlier meeting.

The Krisp plugin in the Claude Marketplace addresses this kind of gap. According to its listing, Krisp connects a user's meeting history to AI tools so that "past decisions, action items, and conversation context are easy to find and use." Each of the three matters to Tomás. The roof question concerns a past decision, the promised phone calls are action items (tasks that came out of a meeting), and the discussion around them is conversation context.

Krisp supplies this context through transcripts and notes. Tomás adds it with the listing's "Add to Claude" link.